A freelance developer is testing a fitness-class app on his Android phone, and every attempt to enter a session is rejected before any video appears. The app is built on the Zoom Video SDK, and it gets its token from a server he wrote.

The Android troubleshooting guide in the partner-built Zoom plugin (in Anthropic's knowledge-work-plugins repository) treats an invalid token and a failed join as one issue, and points first at the backend. It says to verify that the backend issued the token with the correct Video SDK key and secret. Next, it says to confirm three things about the token: the session name, the role claims, and the expiration window. He should open his server code, check which key and secret it uses, and compare the token's session name, role and expiry with the session the app is trying to join.